Two engineers at a logistics firm each want their work listed for Claude users, but they have built it in different ways. Tomás has a service already running on a remote server that speaks MCP. Wen keeps a code repository holding a couple of MCP servers together with several skills. They wonder whether one of them has to repackage everything to match the other.

Neither does, because the Claude directory submission portal, open to developers on paid Claude plans, takes two kinds of plugin submission. A developer can point the portal at a remote MCP server, which suits Tomás. A developer can also submit a GitHub repo that bundles MCP servers and skills, which fits what Wen has. Each engineer picks the route that matches the form of the plugin.